To find out which version of Claude's memory from chats an account uses, look at where the memory controls sit and what they're called. Finding Memory under Settings > Capabilities, or a "Generate memory from chat history" setting in the updated Settings layout, means the account is on the legacy memory experience. Finding a Settings > Memory page, or a "Generate memory from chats" setting under Settings > Your Claude in the updated layout, means it has the new memory experience.